**Feedback and pulse surveys in Windmill HR, compared**

The Windmill HR connector for Claude offers two ways of collecting input from people in Windmill, a performance review platform: feedback and pulse surveys (pulses). The marketplace listing describes them as separate features.

| | Feedback | Pulse surveys |
|---|---|---|
| Starting | Give feedback or a shoutout | Create and schedule a pulse, or send it instantly |
| Getting responses | Request feedback about anyone on the user's team | Nudge people who have not responded |
| Reading | Query everything that has been shared | Analyze the results |
| Suggested prompt | "Summarize the feedback Sarah received this quarter." | "Send the engagement pulse to the engineering team now" |

In the suggested prompts, the feedback question concerns a single named person over a quarter, while the pulse is addressed to a whole team and sent at once.

The feedback side has a detailed set of tool names. Four of them follow a simple verb pattern: `feedback_create`, `feedback_edit`, `feedback_delete` and `feedback_query`. Feedback requests have three of their own, namely `feedback_requests_create`, `feedback_requests_query` and `feedback_requests_cancel`. The last two are `feedback_load_visibility_setting` and `feedback_shoutouts_load_config`.

Both features operate under the same access rule. According to the listing, every kind of access through the connector respects the role and permissions that the user has in Windmill. That applies equally to reading shared feedback about a colleague and to sending a pulse to a team.